The owner of a small bakery has been paying for Claude Max with her personal credit card. She has just opened a business account and wants future charges to land on the business debit card.

Because she subscribed on the web, she can swap cards inside Claude. On a Pro, Max, or Ultra web subscription, she goes to Settings > Billing, clicks the "Update" button next to her payment method, enters the new card details, and clicks "Update" to save.

From then on, the business card is her default payment method, and all future subscription renewals are charged to it. Her personal card is no longer billed. Had she subscribed through Claude for iOS or Claude for Android, she would change the payment method in her Apple App Store or Google Play account.